**Set up once doesn't mean valid forever**

A small team at an architecture firm connected its drawing register to Claude Enterprise and closed the project, treating the setup as permanent. Now the firm wants to connect more internal systems, and a developer is asked two things: will what we have keep working untouched, and can we keep adding?

The drawing register is an MCP server reached through an MCP tunnel, and neither answer should be assumed. Credentials for MCP tunnels in Claude Enterprise have lifetimes, and the limits on these tunnels also include maximums. Both are listed in the "Limits and credentials" reference for Claude Enterprise MCP tunnels. The developer looks up the credential lifetimes to answer the first question, and compares the expansion plan with the maximums to answer the second.